A sparse clinic profile that reflects the truth is better than one forced into categories that do not fit. That is the reasoning Anthropic's legal-clinic plugin gives for how it handles, for example, a tribal court, military justice, environmental justice, appellate-only, international human rights, entrepreneurship/transactional or mediation/restorative-justice clinic. For these, Claude is directed to work from the professor's free-form account of the clinic and to mark each template field as filled, adapted or left empty because it does not apply. The instruction appears in the `/legal-clinic:cold-start-interview` setup skill.